The FiftyOne plugin for Claude is used by asking, in natural language, for what is needed once it has been installed. Its marketplace listing suggests prompts such as "Find and remove duplicate images in my dataset", "Run object detection on my dataset using a Zoo model", "Evaluate my model predictions against ground truth", "Curate my dataset for training", "Create an embeddings visualization of my dataset" and "Scaffold a new FiftyOne plugin". For dataset operations, the FiftyOne MCP Server (`fiftyone-mcp`) must be running.